A ticket lands on a recipe-app engineer's board: "Let staff reach the meal-planning agent server with their work accounts." He needs the order of operations.

On a self-hosted Claude Managed Agents server this is single sign-on through an OpenID Connect (OIDC) identity provider, and it takes three steps.

1. In the identity provider, register the server as an API with an identifier such as `api://cma-server`. Clients then request tokens for that identifier.
2. In the server's settings file, add an entry for the provider under `auth.issuers`.
3. Restart the servers and check that sign-in works.

```yaml
auth:
  issuers:
    - name: okta
      issuer_url: https://login.example.com/oauth2/default
      audiences: [api://cma-server]
      roles:
        - group: cma-admins
          role: admin
```

The identifier from step 1 reappears in `audiences`. Providers that sign tokens for all their customers under one issuer URL, such as Google and GitHub Actions, need stricter `roles` entries than this one.